Names like `get_weather`, `search_database` and `send_email` show the clear, descriptive style recommended for Claude API tools. Two practices for the input schema go with good naming: each property should have its own `description`, and a parameter with a fixed set of values should use `enum`. This property from a weather tool follows both:

```json
"unit": {
  "type": "string",
  "enum": ["celsius", "fahrenheit"],
  "description": "Temperature unit"
}
```